**Can I make the `/ship` review lighter or more thorough? And does that work with `/steward`?**

Pass an effort level to Claude Code's `/ship` command: `low`, `medium`, `high`, `xhigh`, or `max`. It asks for the review of your change at that level, and the default is `high` if you give none. The argument belongs to `/ship` only. `/steward`, which skips the review on an open pull request, doesn't take it.

When you combine arguments, put the effort level first:

```
/ship low +my-lint-bot
```

This asks for a `low` effort review and also has Claude read comments from the bot `my-lint-bot`.